**Does the next sync restore a tampered memory file?**

Not on its own. Take a self-hosted Claude Managed Agents session (beta) in which a shell command rewrites a memory file early on. Your worker keeps syncing after tool calls, yet the rewritten text stays on disk as long as that memory has no newer version in the store. Once a new version exists, the following sync replaces the file. Otherwise the rewrite lasts until the worker is done with the session and deletes the directory. This describes stores attached with `access: "read_only"`.